**Configs on the MCP toolset: slice or map?**

*Anthropic Go SDK, MCP connector. What shape is `Configs`, and where does the tool name go?*

It is a map, and the MCP tool's name is the key. On `anthropic.BetaMCPToolsetParam` the field's type is `map[string]anthropic.BetaMCPToolConfigParam`, with each value holding the setting for that one tool. This enables a tool called `search_tickets`:

```go
Configs: map[string]anthropic.BetaMCPToolConfigParam{
    "search_tickets": {Enabled: anthropic.Bool(true)},
},
```

The server's name does not go in the key; it goes in the toolset's `MCPServerName` field. `Enabled` is set with the `anthropic.Bool` helper. Combined with `DefaultConfig: anthropic.BetaMCPToolDefaultConfigParam{Enabled: anthropic.Bool(false)}`, the map acts as an allowlist. The Claude API's MCP connector is in beta, so the request uses `client.Beta.Messages.New` and the `anthropic.AnthropicBetaMCPClient2025_11_20` beta value.